An engineering manager is sorting her backlog and wondering which jobs an AI coding agent could take on, from small fixes to whole new systems. Datadog's use of Claude Code, as reported on claude.com on July 21, 2026, offers a map with four categories.

Targeted changes covered dozens of bug fixes, performance optimizations and bridges to existing services. Large refactors included work on a custom protobuf parser. Replacing large parts meant new sharding algorithms and autoscaling redesigns. Building entire systems included replacing MongoDB with Postgres, BYOC control planes and ingestion pipelines from scratch.

The map came with a warning that bears on her planning. As work flowed across these categories, Datadog saw it become more complex to generate on one axis and more ambiguous to verify on the other.